**Q: Doesn't Claude forget everything between chats? I keep a career Project, and I assumed it only knows what's in the files I uploaded.**

It can draw on more than the files. Claude's Memory feature lets it learn from your conversations within a Project. For career planning, that means remembering things like your career priorities, target roles and preferences, and building on earlier discussions.

The two mechanisms do different jobs. Project Knowledge holds documents you upload, such as a resume, and makes them available to every conversation in the Project. Memory covers what Claude learns from the conversations themselves.